Jonas, an engineering manager, has two items left on his rollout checklist for Claude in Slack: change how long sessions are kept, and connect the company's GitHub organization. His custom role includes **Claude Tag Admin**, the Enterprise-plan permission for administering Claude Tag without the Owner role, but it covers neither item.

Changing the **Retention period for Claude Tag sessions** setting needs the Owner role or a custom role that sets **Privacy** to **Can manage**. Jonas can ask an Owner to change the period, or ask for a custom role that includes that **Privacy** level.

Installing the Claude GitHub App depends on GitHub: it needs an owner of the GitHub organization. Jonas should find whoever owns the company's GitHub organization and ask that person to install the app. Editing repository grants in bundles, the packages of access Claude uses, is within his permission.